`server_tool_use` is the block type that appears in a Claude API response when Claude calls a server tool, meaning a tool such as web search that the API executes itself. With streaming on, a directly called `server_tool_use` block is delivered through the regular server-sent events (SSE) flow. It begins with a `content_block_start` event, and `input_json_delta` events come after it. That sequence matches the one used for a client `tool_use` block, the block Claude produces when it asks your own code to run a tool.